**Where does the agent work inside a Vercel Sandbox, and do its files survive after the sandbox shuts down?**

In the Vercel self-hosted sandbox quickstart (anthropics/claude-quickstarts), the webhook function creates two directories when the sandbox starts, `/mnt/session` and `/workspace`. It uses `/workspace` as the workdir, the same as the other self-hosted sandbox variants. The files do not survive a shutdown. Both paths are plain directories, not persistent volumes, because according to the quickstart Vercel Sandbox has no volume API. Once the sandbox stops, the working tree is gone.